An engineering manager has a list of hard customer questions that his current model keeps failing, and he wants to know whether switching models could help without reworking his system. Newfront, an insurance platform, reported on that kind of test in Anthropic's customer case study. It had twenty tough questions about benefit plans, insurance terminology and coverage scenarios for its benefits chatbot. Gordon Wintrob, Newfront's co-founder and CTO, described the outcome: "Without any changes to our system, Claude correctly handled twelve of our twenty toughest cases—questions that had stumped other AI models." The figure is twelve out of twenty on Newfront's own question set, as reported by Wintrob, and the case study does not name the Claude model version tested.